Claude Tag, Claude working in a team's Slack channels, is open by default to everyone in the Slack workspace that has been paired with the Claude organization. Out of the box, a person can tag Claude whether or not they have a Claude account. Claude Tag answers using the tools the team has connected, such as Google Drive, BigQuery and GitHub.